**Q: I already sign my MCP server's `requestState`. What should go inside it so a captured value can't be replayed?**

`requestState` is the opaque string a server returns in an `InputRequiredResult` and the client echoes on retry. To prevent replay, the MCP 2026-07-28 specification says servers SHOULD include three things inside the integrity-protected payload and verify each on receipt:

- **The authenticated principal.** Reject state presented by a different principal.
- **A short expiry (TTL).** Reject state presented after it lapses.
- **An identifier for the originating request**, such as the method name and a digest of its salient parameters. Reject state presented on a request that does not match.

These measures bound the replay window and prevent cross-user and cross-request reuse. They do not by themselves guarantee single use, which a server that needs it MUST enforce server-side.